Yuki maintains an older web app and wants to borrow the streaming replies and Allow/Deny buttons from the assistant-ui × Claude Managed Agents quickstart in anthropics/claude-quickstarts. First she checks whether her installed versions are recent enough.

The quickstart runs on Node 22 with Next.js 16 (App Router). It needs `@anthropic-ai/sdk` 0.109.0 or later, because that release is the first with `event_deltas`, the token previews, and the session event helpers. For the interface, `@assistant-ui/react` 0.14.27 is the first line with the `defineToolkit` / `Tools` API and the approval gate on `useExternalStoreRuntime`. The copy-in components under `components/` were generated against that version with `npx assistant-ui add ...` and are MIT-licensed by AgentbaseAI Inc.; the README points to `components/NOTICE.md` for them.